**Q: Our CEO wants to read and sign off on what the agent intends to do before it starts. With the Claude Agent SDK, can I hand her something she can open later, or does the plan only exist while the agent is running?**

You can keep it. Run the agent in plan mode (`permission_mode="plan"`), where it outlines steps without modifying files or executing commands, then capture the plan and save it to a persistent markdown file. Stakeholders can review that file before approving execution.

The Claude Cookbook's chief of staff agent does the capturing with Python helper functions. Those helpers check several places, because the agent may output the plan as direct text, through the Write tool, or in Claude's internal plan directory.